Breaking changes, prompt content and effort settings all need fresh attention when a Claude API application moves to a newer model to save money. The code has to be updated for whatever the new model breaks. Prompts, skills and tool descriptions go through the prompt audit once more. The comparison of effort levels is repeated too, and its starting point is the default of the incoming model. Together these steps make the upgrade a full model migration, whatever the motive behind it.